"From Claude Code to an AI-native SDLC" is an Anthropic webinar, available on demand, whose topics include measurement. It teaches how to take a baseline in which every speed measure is paired with a quality measure. The session comes from Anthropic's Applied AI team, which works with enterprise engineering organizations on the path from first use of Claude Code to an AI-native software development lifecycle (SDLC).